**Q: Billing page says our spend cap is $0. That means no limit, right? If not, how do I edit it? (Claude for government)**

It means the opposite. A spend cap of $0 pauses your organization's spending from the billing account, which is the funding pool that pays for organizations in your tenant. You also can't edit it yourself on that page. The Billing page in the Claude for government organization admin portal displays the spend caps currently set on your organization, but your tenant administrator sets them and they cannot be changed there. If the $0 cap is unexpected, or you need any cap adjusted, contact your tenant administrator.